**Q: I'm cataloguing what the Schwab Advisor Services connector exposes to Claude. Which of its tools are the "get" ones? Exact names, please.**

Nine of the connector's 24 listed tools start with `schwab-as-get-`:

- `schwab-as-get-account-holders`
- `schwab-as-get-balances-detail`
- `schwab-as-get-move-money-activities`
- `schwab-as-get-object-status-events`
- `schwab-as-get-positions-detail`
- `schwab-as-get-standing-authorization-detail`
- `schwab-as-get-statuses`
- `schwab-as-get-tax-withholding-elections`
- `schwab-as-get-transaction-detail`

Four of these names end in `-detail`, for balances, positions, a standing authorization and a transaction. The rest of the Schwab Advisor Services tool set consists of list tools and `schwab-as-diagnostic-ping`. The connector's access to Schwab Advisor Center information is read-only, and it respects the user data access permissions that the advisor's firm has established.